Luis wants his Claude apps gateway's model requests to reach Amazon Bedrock's FIPS endpoint in AWS GovCloud (US). He exported `AWS_USE_FIPS_ENDPOINT=true` in the gateway's environment and found the model traffic unchanged.

That variable doesn't move model requests. The gateway sends them to the FIPS endpoint only when the Bedrock upstream's `base_url` field in `gateway.yaml` names it, in the form `https://bedrock-runtime-fips.<region>.amazonaws.com`:

```yaml
upstreams:
  - provider: bedrock
    region: us-gov-west-1
    auth: {}
    base_url: https://bedrock-runtime-fips.us-gov-west-1.amazonaws.com
```

The gateway reads its file once, at startup, so Luis restarts it. The environment variable has a different job: it selects the FIPS endpoint for the STS calls made by an upstream with `assume_role`.